**A customer's access token ended up in our logs. Now what?**

*It's a Claude Linked billing token. Is relinking the customer enough?*

Order matters: unlink the customer first, then link them again. Whoever holds that OAuth access token can bill the customer until it expires, so treat it as a live secret.

A lost refresh token is a different case. There the fix is to link the customer again.

To prevent a repeat, keep each customer's access token, refresh token and both expiry times in a secret store, readable only by the service that refreshes the tokens. Linked billing is part of Claude Platform OAuth, which is a Beta Service, so endpoints and behavior can change.